**Is the WideSearch figure in Anthropic's Claude cost guide 200 problems or 20? I've seen both and suspect a typo.**

Both numbers are right, because there were two separate runs. The larger one covered 200 problems, with 3 runs per configuration, on August 1 to 2, 2026. The smaller one covered 20 problems, with 3 runs per problem, on August 3 to 4, 2026.

The cost-concentration chart in "Optimizing for cost and intelligence" is built from the 20-problem run. WideSearch is a benchmark of broad web-research tasks graded on a many-row table's completeness and accuracy. When quoting a WideSearch result from Anthropic, say which of the two runs it came from.